For a board-game café's rules explainer on Azure Kubernetes Service (AKS), the developer can already fetch a Microsoft Entra token in Python. How does that token reach the Claude client?

The Anthropic Python SDK's `WorkloadIdentityCredentials` class, imported from `anthropic`, goes in the client's `credentials` argument. It implements Workload Identity Federation, exchanging the Entra token for an Anthropic access token.

```python
import os
from pathlib import Path

import anthropic
import requests
from anthropic import WorkloadIdentityCredentials


def get_entra_token() -> str:
    response = requests.post(
        f"https://login.microsoftonline.com/{os.environ['AZURE_TENANT_ID']}/oauth2/v2.0/token",
        data={
            "client_id": os.environ["AZURE_CLIENT_ID"],
            "grant_type": "client_credentials",
            "scope": "api://<APP_ID>/.default",
            "client_assertion_type": "urn:ietf:params:oauth:client-assertion-type:jwt-bearer",
            "client_assertion": Path(os.environ["AZURE_FEDERATED_TOKEN_FILE"]).read_text(),
        },
        timeout=5,
    )
    response.raise_for_status()
    return response.json()["access_token"]


client = anthropic.Anthropic(
    credentials=WorkloadIdentityCredentials(
        identity_token_provider=get_entra_token,
        federation_rule_id=os.environ["ANTHROPIC_FEDERATION_RULE_ID"],
        organization_id=os.environ["ANTHROPIC_ORGANIZATION_ID"],
        service_account_id=os.environ["ANTHROPIC_SERVICE_ACCOUNT_ID"],
        workspace_id=os.environ.get("ANTHROPIC_WORKSPACE_ID"),
    ),
)
```

`identity_token_provider` receives the function itself, without parentheses, because the SDK calls it again at each refresh. The rule, organization and service account IDs are read with `os.environ[...]`, while the workspace ID uses `os.environ.get`. `<APP_ID>` stands for the audience app registration's client ID.